A language-tutoring app keeps one chat per student running for weeks, and the team behind it worries about the history outgrowing the context limit. They have no particular kind of content in mind to remove. They want long conversations to keep working.

On the Claude API, server-side compaction is the place to start. For most use cases it is the primary strategy for managing context in long-running conversations.

Context editing is a different feature, meant for specific scenarios that need more fine-grained control over what gets cleared. It would fit if the team later added a dictionary tool and wanted to drop only its old results, or wanted to decide how much earlier thinking to keep. Context editing is in beta and requires the header `context-management-2025-06-27`. Its strategies are `clear_tool_uses_20250919` for tool results and `clear_thinking_20251015` for thinking blocks from earlier turns.